Connecting an agent to an authenticated MCP server in Claude Managed Agents (beta, `managed-agents-2026-04-01`) raises two questions: which server, and with which credentials. The agent answers the first at creation, when the `POST /v1/agents` body names the server:

```json
"mcp_servers": [
  { "type": "url", "name": "my-tools", "url": "https://my-mcp-server.example.com/sse" }
]
```

The session answers the second afterward. Its `POST /v1/sessions` body attaches a vault, which holds credentials for that server's URL:

```json
"vault_ids": ["vlt_abc123"]
```

Together, the agent's declaration and the session's vault are the two steps of MCP server integration.